`oauth.appendOfflineAccess` usually stays unset in a Claude Desktop on 3P `managedMcpServers` entry, and for Google it should be unset. Browser sign-in to the MCP server already adds `offline_access`, the scope used for a refresh token, whenever the identity provider lists it in `scopes_supported`. Switching the setting Off does not prevent that addition. The only effect of Off is that the app stops asking Google for a refresh token.